The `status` field on a Claude Managed Agents session create response is the place to learn whether work has begun. When the request included at least one event in `initial_events`, the array of events sent at creation, the agent loop started during that same call. Such a session is created directly in `running` and never passes through `idle` on the way. Code that instead watches for an `idle -> running` transition as its start signal will wait forever.